**A dollar figure for re-caching the conversation on a new model**

Before a requested model switch, Claude Code can tell a hook roughly how many US dollars it will take to write the re-sent context (`context_tokens`) into the destination model's prompt cache, priced at the current cache lifetime (`cache_ttl`) and leaving out the upcoming response. The figure is approximate because the server might re-cache less than everything. The rate may be your organization's configured one (`"configured"`), list price (`"catalog"`), or an assumption for a model with no known price (`"default"`). In PreModelSwitch input, available from v2.1.251, the amount is `estimated_cache_write_usd` and the rate label is `pricing`.